**Code review: asking for the workflow after every run (TypeScript SDK)**

The change under review is for a Claude Managed Agents (beta) client whose agent uses dynamic workflows, meaning that the agent writes a workflow and runs it in phases. The author wants to report each run's result and added a send to the event loop:

```typescript
case "workflow_run.status_ended":
  openRuns.delete(event.workflow_run_id);
  console.log(`Run ${event.workflow_run_id} ended: ${event.result.type}`);
  await client.beta.sessions.events.send(session.id, {
    events: [{ type: "user.message", content: [{ type: "text",
      text: "Print the workflow that you started the run with, word for word, in one code block. Do not start another run." }] }],
  });
  break;
```

**Comment 1: the goal doesn't require it.** Following a run and reporting its result or cost can all be done without the workflow. The `console.log` line already reports the result type, and the added message buys a paid turn each time.

**Comment 2: the wording is right but the timing is wrong.** That text is the message to use for retrieving a workflow, but it should go out when the work is done and no run remains open. Here `openRuns` may still hold another run, and the session has not necessarily gone idle with `end_turn`.

**Comment 3: the reply isn't a record.** The pull request describes the output as the run's stored workflow. The API serves the workflow on no stream or endpoint, so this text is whatever the agent rewrites from its own context. If we keep it anywhere, call it the agent's copy, and verify its phase names against that run's `workflow_run.created`, where names stop at 64 characters.

**Request:** remove the send, and issue it by hand when someone is investigating a specific run.